**Q: My cardiomyocytes have a much larger share of mitochondrial counts than the 5% I usually see. That means they're all dying, doesn't it?**

Not necessarily. The scverse QC guidelines included with the single-cell-rna-qc skill in Anthropic's bio-research plugin name cardiomyocytes and neurons as cell types that naturally have higher mitochondrial content, so context matters. The metric, often written MT%, is the percentage of a cell's counts that come from mitochondrial genes. A high value does indicate cell stress, apoptosis or lysed cells, but the typical level depends on the cells: under 5% for most tissues, and up to 10-15% for metabolically active cells.